**The account team says our Bedrock account has ZDR. Are we finished?**

Not yet, though you skip the opt-in. For an AWS account that already has zero data retention (ZDR) on Amazon Bedrock, check which end customers are eligible, move all other traffic to an account without ZDR, and pick up the setup at **Check the models and set the retention mode**. Moving the traffic is necessary because ZDR on Bedrock applies to the whole AWS account.

Any account that lacks ZDR takes the other path and begins at **Request access in AWS**. That's true even for an account you've already linked in Anthropic's Verification Portal.